**Moving from Codex, Gemini CLI, or Cursor to Claude Code**

A developer who already has instruction files, MCP servers, commands, subagents, and skills set up locally in Google Gemini CLI, OpenAI Codex, or Cursor can carry them into Claude Code with `/import`. Its arguments are `codex`, `gemini`, or `cursor`, plus the optional flags `--dry-run` and `--yes`. Running `/import cursor` takes Claude Code v2.1.265 or newer. Expect the command to be unavailable if feature-flag fetching is off, if you connect through a Claude apps gateway, or if you use Claude Platform on AWS, Microsoft Foundry, Google Cloud's Agent Platform, or Amazon Bedrock.